# Entries in the MCP SEP review queue

The SEP review queue of the Model Context Protocol (MCP) is maintained by release managers and tracks SEPs, the proposals for changing the specification. Each entry records:

* a link to the proposal
* the sponsoring group and its representative
* the sponsor, if one is assigned
* whether the request is for formal review or pre-review
* the readiness date, roadmap alignment and target review cycle